**Does Anthropic keep a copy of my tunnel's connector token?**

*Since I can ask the Claude API for my tunnel token whenever I like, I figure Anthropic has it saved somewhere and just reads it back to me. Is that how it works?*

It isn't. Anthropic does not store the token. When you call Reveal Tunnel Token in the Claude API's Tunnels API, `POST /v1/tunnels/{tunnel_id}/reveal_token`, the connector token (the credential used to run the tunnel) is fetched live for that call. Every later call fetches it live again. The endpoint is part of a research preview that requires the `anthropic-beta: mcp-tunnels-2026-06-22` header and may change without a deprecation period. Handle the returned value as a credential.